Priya runs the authorization server for a recipe-planning company's MCP server. Two partner apps were registered by hand months ago, a few other clients register themselves on the fly, and now users want to connect apps she has never heard of. She worries that supporting them means tearing out what already works.

It does not. SEP-991, a Model Context Protocol proposal created on 2025-07-07, adds OAuth Client ID Metadata Documents as a third registration option. With them, a client's ID is an HTTPS URL pointing to a JSON description of the client. Pre-registration and Dynamic Client Registration (DCR) stay unchanged, and a server MAY support any combination of the three. Priya can keep both existing paths and add the new one beside them.

SEP-991 is Final and preserved as a historical record, so she should check the current MCP specification for authoritative requirements.